**How to track a workflow run's progress through its phases**

This guide applies to Claude Managed Agents (beta) sessions whose agent has dynamic workflows turned on, since those are the sessions that stream `workflow_run.*` events. The goal is a progress display for each workflow run.

1. **Set up the display at creation.** When `workflow_run.created` arrives, store its `workflow_run_id` as your key. Use `name` and `description` for the heading, and use `phases`, the set of phases declared for the run, for the outline. Expect a status event to follow, but don't block on it, because after an interrupt it might never come.

2. **Mark a phase as entered.** `workflow_run.phase_started` tells you that the run moved into one of its phases. It has `workflow_run_id` and `workflow_run_phase_id` (Java: `workflowRunPhaseId`; PHP: `workflowRunPhaseID`; C# and Go: `WorkflowRunPhaseID`).

3. **Mark a phase as left.** `workflow_run.phase_ended` tells you that the run exited a phase. It repeats those two fields and adds a third, `phase_started_id` (Java: `phaseStartedId`; PHP: `phaseStartedID`; C# and Go: `PhaseStartedID`).

4. **Record failures, including refused starts.** `workflow_run.error` covers both an error in a run and a start that the server turned down. It includes `error`. If no run was created, `workflow_run_id` is `null`, which appears as `None` in Python, `nil` in Ruby, `Optional.empty()` in Java and `""` in Go. Check for that value before looking up a display. When a run fails, this event arrives ahead of `workflow_run.status_ended` and has the same error.

5. **Close the display** on `workflow_run.status_ended`.